**Is there some flag on an organization webhook endpoint that tells me whether it's protected by my key or Anthropic's? Ours predate our customer-managed key.**

No field shows that. With organization webhooks (beta on the Claude API), an endpoint created before your default workspace's customer-managed encryption key took effect keeps each value under Anthropic's key until a request encrypts it with yours. Moving everything takes two requests per endpoint, each with the `anthropic-beta: webhooks-2026-10-07` header:

```
POST /v1/organizations/webhooks/{webhook_endpoint_id}
POST /v1/organizations/webhooks/{webhook_endpoint_id}/regenerate_signing_secret
```

The first, an update, moves `name` and `description`. The second replaces the signing secret and moves it. The old secret stops working at once, and later deliveries, including retries of earlier events, are signed with the new one, so update your receiver right away.